Before adding anything to Claude, an operations lead at a freight company likes to know exactly what comes with it. A colleague has suggested a decision-making add-on for choosing between two warehouse leases, and he asks how many parts it has and what each part does.

The add-on is Genius Council, a plugin by Lex from SigmaStudioz in the Claude marketplace, and its contents list is short. Under "What's included" there is a single item, labeled as a skill and named `genius-council`. Its description begins: "Weigh a real decision through ten named problem-solving habits at once". The number ten refers to the habits, which serve as the members of the council, and all of them belong to that one skill. He would therefore be adding one skill, `genius-council`, and putting the lease question to it.